The weekly reliability chart for a patent-landscape explorer shows "agent deaths" climbing, yet analysts report no missing results. The rise began when the team gave the lead agent a second model to consult and started tidying away finished helpers.

The chart counts `session.thread_status_terminated`, an event on the session stream of Claude Managed Agents (beta). It means that a thread, the isolated event stream of one agent, has terminated. Example causes include:

- the thread was archived;
- it hit an unrecoverable error;
- it was an advisor consultation thread and the consultation ended. An advisor is a model the primary thread can consult mid-turn for guidance.

Only the second of these is a failure. The event identifies its thread by `session_thread_id` and `agent_name`, so the chart can set aside archived and advisor threads. `GET /v1/sessions/{sid}/threads/{tid}` returns the thread, including `archived_at` and its `agent`.